Keep the CSV file behind any usage or estimated spend number reported from a Claude for Government tenant, because the same number can be higher when it is loaded again later. Recent activity may also be missing for a short while: today's usage is included, but with a lag of one to two hours. This timing applies to the figures on the **Analytics** page in the tenant admin portal, which is in beta.